The cold-start-interview skill, which sets up the ai-governance-legal plugin in Anthropic's claude-for-legal repository, gives Claude a reading rule for the company's AI or acceptable use policy: "Extract every commitment and prohibition." The reason given is that these bind every impact assessment and every vendor review. The plugin's impact assessment skill needs them in order to check new use cases against the policy the company has stated.